Tool result clearing is one of several request and account settings under which the MCP connector (beta) in the Claude Messages API can leave out images from Model Context Protocol (MCP) tools, even with `mcp-client-2026-11-21`. The same can happen when a fallback model has taken over before the tool returns the image, or when the request has a tool or MCP server that the API recognizes as a health or finance service. At the organization or workspace level, customer-managed encryption keys, Access Transparency, or zero data retention can have this effect too.